**Telling staff what to do after a connection change**

Olu runs infrastructure for an insurance broker that manages Claude for Microsoft 365 from the Enterprise Admin Console. He has two changes planned: a new address for the company's gateway this week, and a move to a cloud provider next quarter. He wants to know whether staff must do anything.

After an admin changes the connection, members should select "Logout" in the add-in and sign in again, so the provider move needs an announcement. That announcement should warn that logging out deletes each member's saved Outlook conversations and writing style.

This week's change is lighter. A new gateway address or header applies without logging out, as long as the member's token still works. Staff whose tokens remain valid at the new address can stay signed in.